**Case comparison: two Docker Compose restores that need different cleanup**

Two teams run self-hosted Claude Managed Agents on Docker Compose. Both have swapped in a restored database and haven't yet started a server.

**Team A** took its backup on a release earlier than 0.20.0. Since then it has removed one vault credential and replaced the key that signs workers' tokens. The removed credential is back in the restored database, and the server could use it immediately on startup, so the team revokes it at the service that issued it. The earlier signing key is back too, so the team deletes it from the old Compose directory, which causes the server to create a new key when it starts:

```bash
echo "DELETE FROM store_config WHERE key = 'worker_token_key';" \
  | docker compose exec -T postgres sh -c 'psql -U "$POSTGRES_USER" -d "$POSTGRES_DB"'
```

Team A skips the step that stops schedules and workflows, which backups from before 0.20.0 don't need.

**Team B** backed up on 0.20.0 and has changed no vault credential or signing key since. It has nothing to revoke and leaves the signing key alone. Its backup, however, can hold work that restarts together with the server. In the old Compose directory, the team pauses all scheduled deployments and saves the IDs that come back:

```bash
docker compose exec -T postgres sh -c 'psql -U "$POSTGRES_USER" -d "$POSTGRES_DB" \
    -c "UPDATE deployments SET paused = TRUE, next_run_at = NULL WHERE archived_at IS NULL AND NOT paused RETURNING id"'
```

It then ends any dynamic workflow run that must not continue.

The two checks are independent. A team with a 0.20.0 or later backup that had also replaced secrets would do both sets of cleanup.